**Q: Can the Ticket Tailor plugin for Claude change a checkout form, or can it only read one?**

It has tools for reading, plus one update tool that works at the level of a form element. The Ticket Tailor plugin's listing in the Claude marketplace shows four checkout form tools:

- `checkout_forms_get`
- `checkout_form_elements_get`
- `checkout_form_element_by_id_get`
- `checkout_form_element_update`

Judging by the names, the first retrieves checkout forms, the second retrieves the elements of checkout forms, and the third fetches a single element by its ID. The fourth, `checkout_form_element_update`, is the one of the four that makes a change, and what it updates is a checkout form element.